`~~incident management` is the placeholder that the Engineering plugin in Anthropic's knowledge-work-plugins repository uses for its Incident management connector category. It stands for whichever incident management tool the user connects. PagerDuty is the MCP server included with the plugin here. The "Other options" column of the plugin's CONNECTORS.md adds three further products for this category: Opsgenie, Incident.io and FireHydrant.